Sixty thousand milliseconds, or one minute, is the buffer that the Zoom plugin's Express.js OAuth example (Anthropic's knowledge-work-plugins repository) leaves before a token's expiry. When `tokens.expiresAt < Date.now() + 60000` is true, the code sends `grant_type=refresh_token&refresh_token=${tokens.refreshToken}` to `https://zoom.us/oauth/token` using Basic client credentials, then stores both tokens from the response:

```javascript
await storeTokens(userId, {
  accessToken: response.data.access_token,
  refreshToken: response.data.refresh_token,
  expiresAt: Date.now() + (response.data.expires_in * 1000)
});
```

A token with more time left is handed back unchanged. The helper that holds this logic is `getValidToken(userId)`.